**Two ways that people join a tenant**

People enter a Claude for Government tenant either by signing in or through the agency's directory. A first sign-in creates the account when no directory sync exists, and it also does so alongside a sync for anyone the directory has not sent, as long as a sign-in rule, which places people in an organization, matches them. Agencies that want account creation, updates, and deactivation to follow the directory automatically can add the optional second route, SCIM provisioning, in which the identity provider pushes users and groups.